# Checklist: swapping the executor model in an advisor setup

Changing the executor (the model that does the work and consults the advisor model) alters several behaviors of the Claude API's advisor tool, a beta feature enabled with `advisor-tool-2026-03-01`. Check these items before rolling out.

**Forced calls.** If any request sets `tool_choice` to `{"type": "tool", "name": "advisor"}`, confirm that the new executor accepts forced tool use. A model that rejects it produces a `400 invalid_request_error`. Manual extended thinking (`thinking: {type: "enabled"}`) in place of adaptive thinking produces the same error.

**Prompted calls.** Where forcing is unavailable, ask through prompting. Opus executors have dedicated prompting guidance for increasing advisor calls. Any other executor gets the mid-conversation nudge, a short reminder sent as a user message when no call has happened yet. Neither method guarantees a call, so measure the call rate again.

**Thinking retention.** With thinking on and no explicit `clear_thinking` (the context editing setting that controls how many thinking turns are kept), the default depends on the model:

| Default | Models |
| --- | --- |
| `keep: {type: "thinking_turns", value: 1}` | Opus before Claude Opus 4.5, Sonnet before Claude Sonnet 4.6, Haiku through Claude Haiku 4.5 |
| All turns kept | Claude Opus 4.5 and later Opus, Claude Sonnet 4.6 and later Sonnet, Claude Haiku 5.5, Claude Fable, Claude Mythos |

Any `keep` value other than `"all"` shifts the transcript quoted to the advisor each turn, so the advisor's prompt cache misses. Cost rises while advice quality stays the same. Set `keep: "all"` to keep that cache stable.

**Priority Tier.** Commitments apply to each model independently. The executor's commitment never covers advisor calls, which run at Priority Tier only when your organization holds a commitment on the advisor model too.